A platform engineer named Tomás placed a script called `claude` at the front of everyone's `PATH` so that the company's sandbox tool would run first. It works when developers type `claude`, yet his audit log shows the background service and the sessions in agent view running without the sandbox.

The gap comes from how Claude Code starts those processes. The background service and the sessions it hosts start from the binary's direct path and never look up `claude`, so a wrapper on `PATH` cannot reach them. To cover them, Tomás needs `CLAUDE_CODE_PROCESS_WRAPPER` (Claude Code v2.1.208 or later) or the equivalent `processWrapper` setting (v2.1.210 or later), set to his launcher's absolute path:

```json
{
  "env": {
    "CLAUDE_CODE_PROCESS_WRAPPER": "/opt/corp/launcher"
  }
}
```

Claude Code then starts these processes through the launcher, except on Windows, where the variable is ignored.